A team adjusts `speed` between two calls of one Claude API conversation, sends the same words as before, and sees a cache write where it expected a read. The same would have happened had it changed `effort` or the thinking configuration, or switched the output format used with structured outputs, which drops the cache for that conversation. Editing a tool definition or the system prompt has that effect too. All of these belong to the list of changes that invalidate prompt caching.